The `auto` policy on Claude Managed Agents (beta), under which the server evaluates each tool call, can read tool results from earlier in the session. Text inside one of those results can therefore influence how a later call is evaluated. Use `auto` together with four other controls:

- limited networking
- a key with narrow permissions
- a budget
- an alert on idle sessions